**Q: What do you actually do, hands-on, in the Code with Claude session on how Anthropic engineers use Claude Code?**

According to Anthropic's description of "How we Claude Code," the work has two parts. First, participants configure a real repository the way Anthropic does internally. Four kinds of setup are named: project context files, custom commands, hooks and subagents.

The second part is a comparison. Participants run the same task twice in Claude Code, once "stock," meaning without that configuration, and once "tuned," meaning with it in place. Because the task stays the same across both runs, attendees can look at what the setup changes. The description puts it this way: "run the same task stock versus tuned and see the difference for yourself."